A complexity theory student has drafted an argument that builds an object differing from everything in some class. He suspects that his construction costs more logical power than he has claimed, but he can't say where.

Pattern 35 in `verifier_patterns.md`, a reference file of the math-olympiad plugin from anthropics/claude-plugins-official, addresses this. Its title is "Count quantifiers before diagonalizing". Before a proof sets out to "diagonalize against class C using property P", the verifier asks whether *certifying* P is an ∃-statement (there exists) or a ∀-statement (for all).

To run the check, the student writes the diagonalization as a formula and counts the alternations between quantifiers. If he needs ∀∃ to describe the witness, he has jumped a level in the hierarchy, and the diagonalizer sits higher than the draft says.